**Timeline: from follow-up questions to result in `tres-request-skill-update`**

The feedback skill of the TRES Finance plugin for Claude Code, `tres-request-skill-update`, guides Claude through numbered steps. Steps 1 and 2 identify the submitter and classify the feedback, and the remaining four run in this order.

**Step 3, Dig Deeper.** Claude is told to put category-specific follow-up questions to the user, one or two per turn and in a conversational rather than interrogative manner. Questions already answered are skipped. The target is feedback detailed enough that whoever reads it understands the context and can act with no further questions.

**Step 4, Preview.** The user sees a draft with a Headline of 80 characters at most, a Category, an Area (a skill name, "MCP" or "General"), the Org, a structured description covering context, substance, supporting details and impact, and comma-separated Tags. Claude revises it if the user wants edits and moves on only after explicit confirmation.

**Step 5, Submit.** Claude calls the TRES MCP tool `save_ai_conversation_feedback`, passing `headline`, `description`, `conversation`, `tags`, `agent_name` and `agent_email`. The last two come from git config; without it, the system username serves as `agent_name` and the email is left empty. The `conversation` value covers only the last 30 exchanges (user and assistant pairs), not the whole session, written as lines labelled `USER:`, `ASSISTANT:`, `TOOL_CALL:` (the tool name and its arguments) and `TOOL_RESULT:` (a one-line summary).

**Step 6, Report Result.** On success, Claude thanks the user and says the team will review the feedback. For a bug or blocker it adds: "If this is urgent, reach out to the team directly as well." On failure, it surfaces the error from the MCP tool and suggests checking that the TRES API token is valid and trying again, as the issue may be transient.